**The `env` block for LLM gateway variables**

The `env` block of a Claude Code settings file is the place to put your gateway variables when you route Claude Code through an LLM gateway. Use it rather than exporting the variables in your shell. Background sessions, the conversations that run without a terminal and are managed in agent view (research preview), then read the gateway variables together with the rest of their settings. A gateway exported only in the shell reaches a background session only under limited conditions.